An aquarium shop's stocking advisor checks tank size and species compatibility through tools. Its Python code reads only the first item of each response, so customers sometimes see an empty line and sometimes miss the answer.

The advisor calls `claude-opus-5-5` on the Messages API with `thinking.display` set to `"updates"` and the `thinking-display-updates-2026-08-18` beta. A response can then mix progress updates (short notes between tool calls, delivered as thinking blocks), tool calls and text. The code should walk all of `response.content` and match on `block.type`:

```python
for block in response.content:
    match block.type:
        case "thinking" if block.thinking:
            print(f"Update: {block.thinking}")
        case "tool_use":
            print(f"Tool call: {block.name}")
        case "text":
            print(block.text)
```

The guard `if block.thinking` skips empty thinking blocks, which is how reasoning blocks arrive under this beta setting. The `tool_use` case shows the tool's name, and the `text` case shows remarks and the final answer.